Lena maintains a dashboard listing the access groups in her retailer's Claude Enterprise organization. After relabeling a group, she wants to refresh its row and wonders what data comes back from the rename.

The Claude API's Update RBAC Group endpoint, `POST /v1/organizations/rbac_groups/{rbac_group_id}`, returns an `RBACGroup` object. The example 200 response is:

```json
{
  "id": "rbac_group_012rppKaSVsmTo6NqRDXQXNF",
  "created_at": "2024-10-30T23:58:27.427722Z",
  "name": "Engineering",
  "role_ids": [
    "rbac_role_016J8xVtKpDq3Wy9ZmN2hR4s"
  ],
  "source_type": "direct",
  "type": "rbac_group",
  "updated_at": "2024-10-30T23:58:27.427722Z"
}
```

From this reply Lena can match the row by `id`, display the new `name`, list the `role_ids`, and show the `created_at` and `updated_at` timestamps. The example's `type` is `"rbac_group"` and its `source_type` is `"direct"`. Groups whose source type is `"scim"` are provisioned by an identity provider and cannot be modified via the API. The RBAC Groups API is open to Claude Enterprise organizations only.